# Decision guide: `Delete`, `Archive` or neither in the Go SDK's organization services

Before writing cleanup code against the Anthropic Go SDK (anthropic-sdk-go), check which method the resource actually has. The beta services under `client.Beta.Organization` give different answers.

**If the resource is an external key, use `Delete`.** `client.Beta.Organization.ExternalKeys.Delete(ctx, externalKeyID)` sends DELETE /v1/organizations/external_keys/{external_key_id} and returns `*anthropic.BetaOrganizationExternalKeyDeleteResponse`. To find candidates first, call `List` with `anthropic.BetaOrganizationExternalKeyListParams`. That sends GET /v1/organizations/external_keys and returns `*pagination.PageCursor[anthropic.BetaExternalKey]`.

**If the resource is a federation issuer or a federation rule, use `Archive`.** `client.Beta.Organization.Federation` contains `Issuers` (/v1/organizations/federation_issuers) and `Rules` (/v1/organizations/federation_rules). Each has the five methods `New`, `Get`, `Update`, `List` and `Archive`, with no `Delete` among them.

For a rule, `Archive` posts to /v1/organizations/federation_rules/{federation_rule_id}/archive:

```go
var body anthropic.BetaOrganizationFederationRuleArchiveParams
rule, err := client.Beta.Organization.Federation.Rules.Archive(ctx, federationRuleID, body)
```

**If a rule only needs inspecting or editing, use `Get` or `Update`.** Both address /v1/organizations/federation_rules/{federation_rule_id}, `Get` by GET with `BetaOrganizationFederationRuleGetParams` and `Update` by POST with `BetaOrganizationFederationRuleUpdateParams`. They take `federationRuleID` ahead of the params struct, as `Archive` does, and all three return `*anthropic.BetaFederationRule`.

**If the resource is an organization API key, neither method is offered.** `client.Beta.Organization.APIKeys` consists of `Get`, `Update` and `List`, so code that calls `Delete` or `Archive` on it refers to a method outside that set.